In the Meeting SDK React Native runbook of the Zoom plugin for Claude, the fast decision tree has a branch for a UI that loads but cannot join the meeting. It points to a wrong role, a wrong ZAK or a wrong password field, or to invalid meeting data. Elsewhere the runbook lists the ZAK as a credential for host start flows, required when needed.